# A week in one Slack channel: which Claude Tag instructions apply?

Claude Tag is Claude working as a teammate in Slack. The Claude Tag API, a beta for Claude Enterprise organizations only, lets scripts configure it. This timeline follows the instructions stored for one channel.

**Monday.** A Python script that uses the Anthropic SDK stores instructions. The SDK sends the `experimental-claude-tag-2026-10-21` beta header itself.

```python
import anthropic

client = anthropic.Anthropic()

channel = client.beta.organization.claude_tag.slack_channels.create(
    slack={"workspace_id": "T01ABCD2EFG", "channel_id": "C05HJKL6MNP"},
    settings={"instructions": "Link to the ticket in every reply."},
)

print(channel.id)
```

**Tuesday.** An administrator rewrites those instructions in claude.ai. Her text now applies. A value written through the API has no special standing, so a person can replace it.

**Wednesday.** The script runs again. The channel is already set up, so the request replaces the setting that it sends and keeps the others. Monday's text is back.

**Thursday.** A colleague changes the same setting from Slack, and that edit takes over.

One rule decided all three conflicts: the newest change holds, whether it arrived through the API, claude.ai or Slack. None of the three outranks another.

**Friday.** The team wants the script's text to stay, so it uses Claude Tag read-only mode. That mode blocks most manual changes but not every one, so the team keeps auditing the channel's settings through the API. Claude Tag changes also record events in the Activity Feed, which gives the team a second place to look.